**Reply to a support ticket: "Can we use async compaction on Bedrock?"**

Yes. Async compaction, officially background compaction, lets a conversation with Claude continue while a summary of its history is produced. It is in beta, and the beta name is `compact-2026-09-04`.

**Platforms.** The beta is offered on Amazon Bedrock and on Amazon Bedrock `bedrock-runtime`, as well as the Claude API, Claude Platform on AWS, Claude Models on Google Cloud (Google managed) and Microsoft Foundry. Your ticket mentions `bedrock-runtime`, which has one difference to note: you reach the feature through the InvokeModel API, and you send the beta in the request body.

**Models.** The feature supports these model IDs:

- Opus: `claude-opus-5-6`, `claude-opus-5-5`, `claude-opus-5`, `claude-opus-4-8`, `claude-opus-4-7`, `claude-opus-4-6`
- Sonnet: `claude-sonnet-5-6`, `claude-sonnet-5-5`, `claude-sonnet-5`, `claude-sonnet-4-6`
- Haiku: `claude-haiku-5-5`
- Fable: `claude-fable-5-2`, `claude-fable-5-1`, `claude-fable-5`
- Mythos: `claude-mythos-5-2`, `claude-mythos-5-1`, `claude-mythos-5`, `claude-mythos-preview`

Each platform offers its own selection from this list. Claude Opus 5.6, for instance, is listed for `bedrock-runtime` but not for the other Amazon Bedrock option, so confirm your model on the platform you use.

**Request format.** You also asked which parameter makes the call asynchronous. There is no special format to learn. You send the same compaction request as in the regular, blocking compaction loop, and the same compaction block comes back. What you know about continuing from the summary and about handling a missing summary or an error carries over unchanged. Your application supplies the concurrency by starting the request with whatever tool its language provides, such as a `ThreadPoolExecutor` in Python, and moving to the next turn without waiting.